Both the 400 error `Schema is too complex for compilation.` and the 180-second compilation timeout in Claude structured outputs are resolved by reducing the schema's complexity. The error reports that a request exceeded internal limits on compiled schema size. The timeout is a final limit that very large compiled results might reach. Optional parameters, union types, nested objects, and the number of tools are features that can inflate the compiled result. Some limits differ on Claude 5.5 and earlier models.